**Cost of a `/btw` side question in Claude Code**

A `/btw` side question, which asks about the current Claude Code session without adding to its history, is low in cost under specific conditions. The question has to be asked in the terminal overlay, it has to be about the main conversation, and the conversation's prompt cache has to be warm. When those conditions hold, the question costs little beyond the answer itself.